A DevOps engineer has cloned anthropics/financial-services on a Friday afternoon and wants the deck-building agent running before he leaves. He needs to know which settings to provide and which command to type.

For the Pitch Agent managed-agent template, he sets three environment variables: `ANTHROPIC_API_KEY`, plus `CAPIQ_MCP_URL` and `DALOOPA_MCP_URL` for the CapIQ and Daloopa MCP data connectors. Then, from the template's directory, `managed-agent-cookbooks/pitch-agent`, he runs the deploy script with the slug `pitch-agent`:

```bash
export ANTHROPIC_API_KEY=sk-ant-...
export CAPIQ_MCP_URL=... DALOOPA_MCP_URL=...
../../scripts/deploy-managed-agent.sh pitch-agent
```

The script uploads skills, creates the leaf workers and calls `POST /v1/agents` with the resolved config. To see the steering events that he can send to the deployed agent, he opens `steering-examples.json`, which ships with the template.